**Q: Our organization's spend limit shows `is_enabled: false`. Did we lose the amount we configured, and can I toggle that flag on individual users' limits?**

Your amount is safe, and the flag isn't a toggle. In the Claude API's beta organization endpoints, `is_enabled` on a spend limit object is read-only. It is `false` in one case: on the `organization` limit, when extra usage is switched off for the organization. The `amount` is kept during that time and applies again when extra usage is switched back on.

For every other kind of limit, including per-user limits, `is_enabled` is always `true`. It therefore can't be used to pause a single member's limit.